**I'm on Claude's legacy memory and one important fact didn't survive my import. Can I put it in by hand?**

Yes, you can add it as an edit to Claude's memory. In the updated Settings layout, go to Settings > Your Claude and select "Open" or "Manage" next to Claude's memory. In the older Settings layout, go to Settings > Capabilities and click "View and manage memory." From there, enter the information as an edit. These steps apply to the legacy memory experience, which you have if Memory appears in Settings > Capabilities or you see a "Generate memory from chat history" setting. Manual edits are useful because Claude's memory focuses on work topics and may drop unrelated personal details during an import.